# Decision guide: partner plugin or community skill in Claude for Legal

Besides its first-party plugins, Anthropic's Claude for Legal repository gives two routes to outside work. They differ in who stands behind the code.

**If you want a vendor's product, look under `external_plugins/`.** Plugins in that directory are built and maintained by their vendors. They install from the Claude for Legal marketplace like any other plugin, but the code, the connector and the support channel all belong to the vendor.

The listed example is `cocounsel-legal` from Thomson Reuters. It adds Westlaw Deep Research, which returns fully cited reports on caselaw, statutes, regulations, Practical Law and secondary sources, across up to three U.S. jurisdictions per run. Choose it only if you have a CoCounsel Legal subscription with the MCP connector enabled; that connector uses OAuth. Support goes to cocounselsupport@tr.com.

**If you want a community skill, go through `legal-builder-hub`.** The README notes that LegalOps Consulting's `lpm-skills`, Lawvable and similar registries already list dozens of legal skills, none of which anyone certifies. A random skill pulled from GitHub is code that runs with access to your matter files, your practice profile (the file describing your playbook) and your research connectors. The hub plugin handles discovery and install, with watched registries, SHA-pinned updates, a QA framework and a mandatory trust check before anything lands in your environment.

**If you are writing a skill for lawyers, review it before publishing.** Community skills face the same design review as the first-party plugins, and the README advises builders to run it on their own work:

```
/legal-builder-hub:skills-qa
```

The README describes this as "the review a lawyer would do if they could read code."